`git.allowed_push_refs` (`CMA_GIT__ALLOWED_PUSH_REFS`) names the branches that agents can push to on a self-hosted Claude Managed Agents server, each under `refs/heads/`. An entry ending in `/` allows every branch under it, and any other entry allows that one branch. The setting has no default, and without it agents can't push. Whatever it contains, the server always refuses a push that deletes a branch or changes something other than a branch, such as a tag.